After twenty years of administering Linux servers, Reza edits command lines from muscle memory. In the Claude Code prompt he wants the delete-word shortcut and the word-jumping keys to behave the way they do in Bash.

Claude Code 2.1.238 added the `keybindingFlavor` setting for this. Its default, `"classic"`, is unchanged, so Reza has to choose the other value:

```
keybindingFlavor: "readline"
```

With `"readline"`, Ctrl+W in the prompt deletes back to the previous whitespace, as in Bash.

Version 2.1.239 extended `"readline"` to match Bash for word keys. Alt+F and Ctrl/Option+→ stop at the end of the word. Alt+D deletes to the end of the word, and Ctrl+Y pastes the deleted text back. Punctuation separates words. Reza needs 2.1.238 for the Ctrl+W behavior and 2.1.239 for the word keys.